**Q: What does the clinical-trial-protocol skill show at the very end?**

That depends on the mode chosen at the start. The clinical-trial-protocol skill in the anthropics/healthcare GitHub repository has two working modes. In Research Only mode, it tells Claude to display the location of the research summary and offer to continue with the full protocol. In Full Protocol mode, Claude is to congratulate the user and display the protocol's location along with next steps. The final output also includes a reminder of the disclaimers, which say among other things that the protocol is preliminary and is not an official FDA or IRB determination or approval.